A local news site posts city council meeting minutes, and its editors click buttons to get a summary, a list of votes or a headline from Claude. All of those buttons send the same long minutes document. The site's engineer wants a working TypeScript call that avoids paying full price for that document on every click.

Automatic prompt caching in the Claude API does this. With `@anthropic-ai/sdk`, the document goes in `system`, the editor's request goes in `messages`, and a top-level `cache_control` turns caching on:

```typescript
import Anthropic from "@anthropic-ai/sdk";

const client = new Anthropic();

const response = await client.messages.create({
  model: "claude-opus-5-6",
  max_tokens: 16000,
  cache_control: { type: "ephemeral" },
  system: largeDocumentText,
  messages: [{ role: "user", content: "Summarize the key points" }],
});
```

Here `largeDocumentText` holds the minutes. The API caches the last cacheable block, bills the opening request in full, and discounts the cached portion on subsequent requests.